**Which token numbers can my mod read per request, and can it tell which model responded?**

In a Claude Code mod's `turn.step` hook, which runs for each request to the model, the finished result has a `usage` object with the counts that the Claude API reports for that request: `input_tokens`, `output_tokens`, `cache_read_input_tokens`, and `cache_creation_input_tokens`. It also holds the `model` that answered. A result can report no token counts, so test for `usage` first.

```javascript
on('turn.step', async function* ($, e, next) {
  const result = yield* next(e)
  if (result.usage) {
    $.ui.log(result.usage.model + ': ' + result.usage.input_tokens + ' in, ' + result.usage.output_tokens + ' out')
  }
  return result
})
```

These figures cover a single request. The totals for a whole turn arrive as `e.usage` on `turn.complete`.